**Mobile app restriction setting**

The Mobile app restriction setting decides whether members of a Claude organization can use Claude Mobile apps with their work account. Owners, Primary Owners, and users in custom roles with Owner access can change it. Both Team and Enterprise plans include the setting, but applying a restriction to specific roles, so that only some people are affected, requires an Enterprise plan.